A genealogy research helper gives Claude web search along with a custom tool that saves family-tree entries. Some responses come back unfinished, and the code handles all of them the same way: it discards the response and sends the identical request again.

The `stop_reason` field in a Claude Messages API response separates two cases that need different treatment:

- `max_tokens` means that the response hit the `max_tokens` limit and was cut off. When this happens during tool use, such as partway through a long family-tree entry, retry the request with a higher `max_tokens` value.
- `pause_turn` can appear when server tools such as web search are in use. Keep the paused response and pass it back as-is in a subsequent request to continue the conversation.

The helper's blanket resend does neither: it keeps the same limit in the first case and throws away the paused response in the second.